A wealth adviser receives a valuation workbook and wants to follow how the discounted cash turns into a per-share figure that she can compare with today's quote.

The valuation summary in the dcf-model skill of Anthropic's financial-services repository, which Claude follows when building discounted cash flow (DCF) models, lays out that path. The sum of the present values (PV) of free cash flows (FCFs) and the PV of terminal value combine into enterprise value. Subtracting net debt gives equity value. The summary then lists shares outstanding, the implied price per share, the current stock price and the implied upside or downside.

```csv
Sum of PV FCFs,XXX,,,,,
PV Terminal Value,XXX,,,,,
Enterprise Value,XXX,,,,,
(-) Net Debt,(XX),,,,,
Equity Value,XXX,,,,,
,,,,,,
Shares Outstanding (M),XX.X,,,,,
IMPLIED PRICE PER SHARE,$XX.XX,,,,,
Current Stock Price,$XX.XX,,,,,
Implied Upside/(Downside),XX%,,,,,
```

The repository states that its agents draft work for review by a qualified professional and do not make investment recommendations.